**Why an older Claude Desktop refuses a device profile with the SSH and WSL retention key**

A device on an older Claude Desktop version may reject its device profile, and lose the effect of the settings made in Setup as well, when that profile carries a key the version does not recognize. The trigger differs by platform. One unrecognized key can be enough on Linux, while Windows refuses when the profile has nothing but such keys. Updating every device first avoids the problem. This order of steps applies to the key for deleting idle SSH and WSL Code sessions, introduced in v18.19841.1 (2026-12-01) as `codeSessionRetentionIncludeSshAndWsl`.